**Reference card: optional settings and when they apply**

Several settings in Anthropic's Terraform provider for the Claude API are right only under a specific condition. In the table, an *issuer* is the party that signs a workload's identity tokens, and a *rule* is the Workload Identity Federation rule that decides which tokens to accept.

| Setting | Where | Condition or behavior |
|---|---|---|
| `subject_prefix` | Rule | Use it if the issuer keeps one subject format. Include your organization or project, and the branch or environment. |
| Trailing `*` | End of `subject_prefix` | If it is missing, the value matches only a subject that is identical to it. |
| `audience` | Rule | Needed only where workloads mint tokens that carry a custom audience. |
| `applies_to_all_workspaces` | Rule | Meant for a rule that has to reach every workspace in the organization. In other cases, `workspace_id` is preferred. |
| `jwks` with inline keys | Issuer | Best avoided. The keys change only when the configuration changes, so let OIDC discovery locate the signing keys. |
| `workspace_id` | Provider block | With a personal or service account key scoped to the organization, this argument picks the workspace in place of the credential. |

The last row depends on the kind of credential. Ordinarily the credential determines the workspace, and `workspace_id` in the provider block is a safety check: the provider stops when the credential acts in a different workspace. An organization-scoped personal or service account key reverses the roles, and the argument becomes the selector.

A quick test for the `*` row: if your subjects continue past the text you wrote in `subject_prefix`, the rule won't match them until the value ends in `*`.